`input_schema` holds the JSON Schema that describes what a custom tool accepts in Claude Managed Agents (beta `managed-agents-2026-04-01`). A custom tool is an entry in the `tools` array of `POST /v1/agents` that has `"type": "custom"`. For `run_linter`, the schema declares an object with one string property, `file_path`, and lists it as required. When the agent calls the tool and the call is allowed, your code runs it and sends back the result.

```json
{
  "type": "custom",
  "name": "run_linter",
  "description": "Run the project linter on a file",
  "input_schema": {
    "type": "object",
    "properties": {
      "file_path": { "type": "string", "description": "Path to lint" }
    },
    "required": ["file_path"]
  },
  "permission_policy": { "type": "auto" }
}
```